Anders runs a small bakery chain's ordering agent and wants to add a note from Python saying which supplier delivers rye flour, then see all the notes kept in the same place.

In the Anthropic Python SDK, such entries are beta memories, and they are nested under memory stores. Both calls go through `client.beta.memory_stores.memories` and take the store's ID first:

```python
memory = client.beta.memory_stores.memories.create(memory_store_id, **params)
items = client.beta.memory_stores.memories.list(memory_store_id, **params)
```

`create` sends POST /v1/memory_stores/{memory_store_id}/memories and returns a `BetaManagedAgentsMemory`. `list` sends GET on the same path and returns `SyncPageCursor[BetaManagedAgentsMemoryListItem]`. The element types differ: a listing holds `BetaManagedAgentsMemoryListItem` entries, whereas creation hands back a `BetaManagedAgentsMemory`, so type hints for the two results cannot be copied from one to the other.